**Where the `pdf` skill keeps its advanced material**

Troubleshooting guides, advanced use of pypdfium2 and coverage of the JavaScript library pdf-lib all sit outside the main guide of the research-agent demo's `pdf` skill. That guide, published in Anthropic's claude-agent-sdk-demos repository, covers essential PDF operations with Python libraries and command-line tools. For each of those three further topics it points to the same file, which is named reference.md.